**Q: I'm new to sales and come out of every customer call with messy notes. Does Claude's Sales plugin have something that tidies them up and helps me write back?**

It does. The command is `/call-summary`, part of the Sales plugin in the Claude marketplace. It accepts either call notes or transcripts and processes them into a structured summary. That output includes action items and draft follow-ups, so you get the next steps from the call along with follow-up text to work from. Like every command in the Sales plugin, `/call-summary` works standalone with web search and your input, which means pasting in your notes is enough to use it.